# Email to a partner team evaluating Claude Managed Agents

**Subject: what we learned before writing any code**

Hi Kenji,

You mentioned that your group might try Claude Managed Agents, Anthropic's feature for autonomous agents, and that you haven't settled on a platform. Here are four things from our own evaluation.

First, maturity. The feature is in beta, and its beta header is `managed-agents-2026-04-01`. Choosing a different platform doesn't change that: the Claude API, Amazon Bedrock, Claude Platform on AWS, and Claude Models on Google Cloud (Anthropic managed) all list it as beta.

Second, the entry requirements if you go with the Claude API, as we did. You need a Claude Console account, which you create or sign in to at https://platform.claude.com/. You then pick one way to authenticate, for instance signing in with the `ant` command-line tool or setting an API key.

Third, the sample code. Anthropic's getting-started examples assume the Claude API. Should you land on Claude Models on Google Cloud (Anthropic managed) or on Claude Platform on AWS, work through that platform's setup steps in place of the ones I just described, and adjust the examples to fit.

Fourth, stored data. A session, meaning a running agent instance that works on a task, is a stateful resource. Its transcript stays around until someone deletes it, so we added deletion to the cleanup list for our experiments. Zero data retention (ZDR) isn't available for Managed Agents, apart from self-hosted Managed Agents under Legacy ZDR.

Best,
Marta